# How to run oc-status every week

The oc-status skill, part of the litigation-legal plugin in Anthropic's anthropics/claude-for-legal repository, drafts status-request emails to outside counsel from a log of litigation matters. These steps cover a weekly run.

**1. Set a reminder.** Automated scheduling needs a scheduled-tasks integration, and the plugin does not bundle one. Create a recurring reminder to invoke the command yourself:

```
/litigation-legal:oc-status
```

**2. Know which files it reads.** All of them sit under `~/.claude/plugins/config/claude-for-legal/litigation-legal/`. The portfolio log `matters/_log.yaml` supplies filtering and fields. A slug is a matter's short identifier, and for each one `matters/[slug]/matter.md` gives current posture and open questions while `matters/[slug]/history.md` gives recent events. `CLAUDE.md` holds the outside counsel directive style, the signer's name and email, and the budget posture.

**3. Add a flag if the default scope does not fit.**
- `--all` drafts for every active matter, regardless of recency.
- `--slug=[slug]` drafts for one matter only, as an ad-hoc request.
- `--no-gmail` skips creating Gmail drafts even if the Gmail MCP integration is available.

**4. Find the drafts.** Each email is written to its own file in a dated folder:

```
~/.claude/plugins/config/claude-for-legal/litigation-legal/oc-status/[YYYY-MM-DD]/[slug].md
```

**5. Read the summary.** The same folder contains `_summary.md`, which records what ran, what was skipped and why. Check it to learn whether Gmail drafts exist. The skill instructs Claude to create them only if the Gmail MCP is authenticated. Without authentication the run is markdown-only, and the summary notes this.

**6. Review and send.** The skill produces drafts. Counsel reviews each one and sends it.